The opening instruction for an agent can travel inside the request that creates its session in the Claude Managed Agents beta. It is written as an event, `{"type": "user.message", "content": [{"type": "text", "text": "Review the auth module."}]}`, and placed in the `initial_events` array of the CreateSession body. A `system.message` or tool-result event is not accepted there. The same body has room for a label in the optional `title` string, key-value pairs in `metadata`, and `"async_tools": {"type": "enabled"}`.